**Reading a domain's routing before and after**

The identity provider connections that a verified domain used for single sign-on before a routing update are found in `previous_idp_connection_ids`, and the ones it uses after are found in `idp_connection_ids`. Each optional array holds IDs such as "idpc_01Ab...", in the order the connections were added to the domain. An empty array means the domain routed, or now routes, to no connection. The affected domain is in the `domain` string. These fields belong to the Claude Compliance API activity `org_domain_sso_routing_updated`, returned by `GET /v1/compliance/activities`.